A team running the same multi-turn agent on several platforms may need two remedies for a remote MCP server whose tools change, something that can produce a 400 on Claude Opus 5.6, Claude Sonnet 5.6, Claude Fable 5.2 and Claude Mythos 5.2. With the MCP connector (beta) on the Claude API or Claude Models on Google Cloud (Anthropic managed), the remedy is pinning the tool list through beta `mcp-client-2026-09-15`. Anywhere else, the affected thinking blocks are dropped by setting `thinking.block_binding.prefix_mismatch_behavior` to `"drop_block"`, which depends on the platform offering beta `thinking-binding-controls-2026-08-01`.